**Q: Porting tracing config to Go. There's no `traces.max_content_bytes` field that I can find. What's the equivalent?**

Go uses an option function: `option.WithOpenTelemetryTracesMaxContentBytes()`. It sets the OpenTelemetry span content limit, which caps how much prompt and response content a span holds in Full content mode (0.75 MB by default).

The Anthropic SDK names this setting `traces.max_content_bytes`, with these language-specific spellings:

| SDK language | Name |
|---|---|
| TypeScript, Java, PHP | `traces.maxContentBytes` |
| C# | `Traces.MaxContentBytes` |
| Go | `option.WithOpenTelemetryTracesMaxContentBytes()` |

A destination's limit is set in the Claude Console instead, under **Maximum content size in MB**.